# Moneytree: Exploring Personal Finances Through Claude

Moneytree is a plugin in the Claude marketplace, listed at claude.com/marketplace/plugins/moneytree under the tagline "Explore your financial data through conversation". The listing carries an "Add to Claude" link, and it describes the result of connecting Moneytree to Claude in simple terms: all of a person's finances are brought into one place, where they can be explored by asking questions.

Two of the benefits that the listing claims follow closely from this idea of a single gathered view. The first concerns spending. Under the heading "Track spending and save", the listing says that users can see exactly where their money goes across every account. The stated purpose of that view is practical, since a user who can see the spending can then cut back on what they don't need.

The second concerns details that are easy to overlook. Under the heading "Keep sight of the whole picture", the Moneytree listing says that users never miss the small things. Its example is a subscription that quietly gets more expensive over time.

These two claims work at different scales. Spending tracking looks broadly at where money goes over all of a user's accounts, while the whole-picture claim is about catching a small item, such as a rising subscription price. In both cases, the way to explore the information is the one named in Moneytree's tagline, which is conversation with Claude.